Running the Claude Cowork message sweep daily means relying on the same channel list and the same reply preferences each time Claude rounds up unread Slack, Teams and Gmail messages by topic. So that those details remain attached from one day's sweep to the next, a user who makes it a daily habit should create a project.